The `@zoom/meetingsdk-react-native` package, which wraps the Zoom Meeting SDK for React Native, comes with a documented Android baseline. The Meeting SDK React Native setup guide of the partner-built Zoom plugin, found in the GitHub repository anthropics/knowledge-work-plugins, attributes two values to the docs: `minSdkVersion = 26` and `targetSdkVersion = 35`. It lists them among the support boundaries that an integration should respect.